The Zoom plugin's UI Toolkit runbook, at `skills/ui-toolkit/RUNBOOK.md` in the partner-built Zoom plugin of anthropics/knowledge-work-plugins, gives specific guidance for SSR (server-side rendering) frameworks. In those frameworks, it says, the Zoom UI Toolkit should be loaded client-side, and it should be cleaned up on unmount. The instruction sits among the runbook's framework constraints, next to its check of peer dependencies.